To find a licensed attorney, solicitor, barrister or other authorised legal professional, a non-lawyer is pointed to a regulator's referral service, described as the fastest starting point. In England and Wales that means the SRA or Bar Standards Board, and in the US the state bar. Scotland, Northern Ireland, Ireland, Canada and Australia have the Law Society, while other places have their own equivalent. The advice appears in the settlement-acceptance message of `matter-update`, a skill in the litigation-legal plugin of anthropics/claude-for-legal.